Seeing what takes up space in the context window, and matching the model and effort to the task, are two skills that Anthropic teaches together to Claude Code users. Both belong to the step named "manage your context", which attendees work through in the Claude Code Level 1 workshop, a free 90-minute session titled "From Ticket to Pull Request".